**Just started auditing our Claude setup. Where can I read which model new conversations begin with, and is it the same for every member?**

Look for `default_model` in the Compliance API's response to `GET /v1/compliance/organizations/{organization_id}/settings`. It reports the organization-wide default: the model and effort level that new conversations start with.

It doesn't necessarily hold for everyone. Members of a custom role that has its own default get that role's default instead. In unified Chat and Cowork, efficient mode or the model router takes its place. The setting is also left out of the response in two cases: when the organization has no single organization-wide default, and when the default is not a publicly available model.